**Claude for Word: undoing a tracked edit**

Claude for Word, the Claude add-in for Microsoft Word on Pro, Max, Team, and Enterprise plans, has a tracked changes mode in which its edits appear as tracked revisions in Word's review pane. An edit made in this mode can be reverted with Word's standard undo shortcut. On Windows the shortcut is Ctrl+Z, and on Mac it is Cmd+Z.